The status-report skill of Anthropic's Operations plugin has two four-column tables for matters that call for attention. Risks and Issues pairs each risk or issue with its impact, mitigation and owner. Decisions Needed pairs each decision with its context, deadline and recommended action.

```markdown
### Risks and Issues
| Risk/Issue | Impact | Mitigation | Owner |
|---|---|---|---|
| [Risk] | [Impact] | [What we're doing] | [Who] |

### Decisions Needed
| Decision | Context | Deadline | Recommended Action |
|---|---|---|---|
| [Decision] | [Why it matters] | [When] | [What I recommend] |
```